An instructor planning an evening course on agent building wants one new concept per lesson, in an order that students can follow. The guided demo in Anthropic's agent-sdk-workshop repository maps onto that plan, because each stage introduces a primitive, meaning a basic building block, of the Python Claude Agent SDK.

Stage 0, basic chat, runs with every switch in `config.py` set to `False` and uses `ClaudeSDKClient` plus `system_prompt`. Stage 1, tools, sets `ENABLE_TOOLS = True` and introduces the `@tool` decorator together with `create_sdk_mcp_server`, which bundles the decorated functions. Stage 2, sub-agents, sets `ENABLE_SUBAGENTS = True` and introduces `AgentDefinition` plus the `Task` tool. Her students rerun `./workshop demo` after each change, and the job stays the same throughout: a briefing on a fictional company.